Marisol coordinates education at a cardiology clinic. This month she owes a handout for patients, a slide for a staff meeting and a diagram of the clinic's internal referral workflow. Her usual approach of stacking shapes in slide software looks amateurish, and she has no illustrator to call.

Claude's BioRender connector suits this spread of work. It gives Claude access to BioRender's professionally designed figure templates, which cover meetings, presentations, research posters, grant applications, publications, patient material and internal workflows. The connector also reaches visual assets that are curated by medical illustrators and updated regularly. Marisol connects BioRender from the connectors directory in Claude, authenticates with her active BioRender account, and then describes each piece she needs. Searching the templates is free on all BioRender plans. Asking Claude to draft a figure counts toward her BioRender AI usage.